One spreadsheet Skill could reasonably be called `analyzing-spreadsheets`, `spreadsheet-analysis` or `analyze-spreadsheets`, just as a PDF Skill could be `processing-pdfs`, `pdf-processing` or `process-pdfs`. In each trio the second name is a noun phrase and the third is action-oriented, and both are acceptable for Agent Skills. The first is the suggested choice because a verb with -ing makes the Skill's activity or capability clear. That pattern is known as gerund form.